**Q: Thinking of shipping an SVG logo for my MCP tool. Will clients display it?**

Not every client is obliged to. The optional `icons` field on a `Tool` in the Model Context Protocol (MCP) 2026-07-28 schema holds a set of sized icons that a client can show in its user interface. Clients that render icons MUST support `image/png` and `image/jpeg` (plus `image/jpg`). They SHOULD also support `image/svg+xml`, which is scalable but requires security precautions, and `image/webp`. PNG or JPEG is the format every icon-rendering client has to handle:

```json
"icons": [
  {
    "src": "https://example.com/weather-icon.png",
    "mimeType": "image/png",
    "sizes": ["48x48"]
  }
]
```